Before installing anything, Devin, a hobbyist who makes beats on weekends and administers networks during the week, likes to know what it connects to. He is looking at a Claude add-on that looks up answers about Ableton Live and wonders whether each lookup goes out to a remote server.

The listing for Ableton Knowledge, Ableton's plugin in the Claude marketplace, addresses this under its privacy heading: "All searches run locally on your machine. This tool does not make any network requests or API calls beyond what Claude makes itself."

Two claims sit in that statement, and both are the listing's own. The searching happens on Devin's computer, and the plugin adds no network requests or API calls. The qualifier at the end matters too: whatever requests Claude itself makes are outside the claim.